Game studios submit 1920x1080 captures to a bug triage service, whose pipeline forwards the files untouched to a Claude model older than Claude 4.7. The glitch markers must appear on those original captures.

Such a model downsizes the capture to 1456x819 and reports positions in that image. The service clamps each value to the resized dimensions and then scales it, here in Python:

```python
def to_original(x, y, original_w, original_h, resized_w, resized_h):
    x = min(max(x, 0), resized_w)
    y = min(max(y, 0), resized_h)
    return x * original_w / resized_w, y * original_h / resized_h

to_original(728, 273, 1920, 1080, 1456, 819)  # (960.0, 360.0)
```

The resized size must come from the limits of the model actually called: 1568 px and 1568 visual tokens here, versus 2576 px and 4784 for Claude 4.7 and later. Using the wrong tier raises no error and silently shifts every coordinate.